**I'm new to embeddings. What does the worked example in the Claude Cookbooks Voyage guide actually demonstrate?**

It demonstrates semantic search, meaning retrieval done in the vector space of embeddings. The Claude Cookbooks embeddings guide starts with a small sample corpus of six documents on topics such as the Mediterranean diet, photosynthesis, rivers and Shakespeare. Voyage AI's `voyage-2` model converts each document into an embedding vector, and the query is embedded too:

```python
query = "When is Apple's conference call scheduled?"
```

A nearest neighbor search then finds the most relevant document by distance in the embedding space. The result is the fifth document, the one giving the date and time of Apple's conference call, which is indeed the document that answers the query.